# Worked example: a Windows laptop with a pinned PAC script

An administrator runs Claude Desktop on 3P 20.24353.0 on Windows and sets the managed key `egressProxyPacUrl` to `http://wpad.example.com/proxy.pac`, a PAC (proxy auto-configuration) script. The script now defines the app proxy, the proxy that the app takes from a pinned key and would otherwise take from the OS. A developer's morning shows which traffic follows it.

**Sign-in.** Brokered Microsoft Entra sign-in runs through Web Account Manager (Company Portal plays this role on macOS). The broker follows the OS proxy settings, not the pinned script, so the administrator sets those through the device's MDM.

**Marketplace sync.** The configured plugin marketplaces sync through the app proxy, resolved for the specific host. In a Bedrock deployment, the app's `aws` CLI calls for sign-in would be resolved the same way.

**Microsoft 365.** When the app starts the local Microsoft 365 connector, it resolves the app proxy for the Microsoft Graph host. Here the script returns `DIRECT` for Graph, so the connector starts without a proxy. On 20.24353.0 or later with `egressProxyPacUrl` set, it then follows the script for each host.

**A task.** The agent runs `pip` in the task's sandboxed shell, where the pinned script is evaluated per request inside the sandbox.

**A Code session in WSL.** On this version, the agent in Windows Subsystem for Linux uses the pinned key. It would not if the distribution had its own proxy setting or the pinned proxy were at a loopback address. The company's proxy intercepts TLS, so its root certificate gets installed in the distribution.